**Q: Besides writing code, what does a team gain in quality from using something like Claude Code on a modernization?**

Anthropic's Code Modernization Playbook points to two benefits for teams working with agentic coding tools like Claude Code. The first is automatic edge case discovery and test generation, which the playbook says improve quality while reducing manual burden. The second is the ability to explore design alternatives quickly. According to the playbook, this helps teams make better architectural decisions, because they can evaluate multiple approaches and understand the trade-offs of each before committing to implementation.